The `gcp` federation issuer is an example of how Google is registered with Anthropic for Workload Identity Federation (WIF), the feature that exchanges a Google-signed identity token for a Claude API access token. Its `issuer_url` points at `https://accounts.google.com`, and its `jwks` type is `discovery`. That mode fits because Google's OpenID Connect (OIDC) discovery document is published for anyone to read. The values can be entered in the Claude Console wizard or sent to the Admin API.

```json
{
  "name": "gcp",
  "issuer_url": "https://accounts.google.com",
  "jwks": { "type": "discovery" }
}
```